**Which headers does List Federation Issuers take?**

*I'm new to the Claude API. The endpoint for listing federation issuers is under beta, so does that mean I must send a beta header? And is the version header mandatory?*

Both are optional on `GET /v1/organizations/federation_issuers`. The endpoint accepts `anthropic-version`, whose value is a string, and `anthropic-beta`, whose value is an array of AnthropicBeta values. The reference curl example sends `anthropic-version: 2026-10-21` and omits `anthropic-beta` entirely.

The part you can't skip is authentication. The call requires an OAuth access token with the `org:admin` scope, sent as `Authorization: Bearer` followed by the token. You get one from `ant auth login --scope org:admin` or a workload identity federation rule, and Admin API keys are not accepted.